**As I remember it, `Left` doesn't detach from a Claude Code background session while the `/btw` overlay is up. So I have to sit and wait for the side answer before going back to agent view?**

That was the behavior before Claude Code v2.1.257, when `Left` didn't detach there. From v2.1.257 on, if you're attached to a background session and the `/btw` overlay is open, pressing `Left` detaches you and returns you to agent view.

Leaving doesn't cancel anything, because the side question keeps running while you're away. The next time you attach to that session, the overlay reopens and shows the side question, or its answer.